**Q: I've never used a slide generator. All I have is some messy notes and a long report. Do I need to write a proper outline before Brightdeck can do anything with them in Claude?**

An outline isn't required. The Brightdeck plugin's listing in the Claude marketplace says that it can turn documents, reports and rough notes into a slide deck, so both your notes and your report are suitable starting material. An outline is just one of the other options: Brightdeck can also generate a full presentation from a topic, an outline or a prompt.